**`betas` in later requests after a server tool is defined by value**

The `betas` list in the Python SDK's `client.beta.messages.create` sets a request's beta headers. `inline-tools-2026-09-15` enables defining tools in a system message, but it doesn't stand in for headers that individual tools require. Dated tool types retain their own beta headers. When a `tool_addition` block defines a server tool that needs one, include that header on every later request in the Claude Messages API conversation, and not only on the request that introduced the tool.